`/goal` is Claude Code's built-in completion checker. It takes a condition on one line:

```
/goal every feature in PROGRESS.md is implemented, committed, and its tests pass
```

After every turn, a separate fast model checks the condition and keeps the session going until it's met. No contract file or hooks are required. The command works the same in interactive Claude Code, `claude -p` and Remote Control, and it can be used with or without the primitives in the anthropics/cwc-long-running-agents repository.